**`TRACEPARENT` in Claude Code's Bash tool**

`TRACEPARENT` is the W3C environment variable that subprocesses of Claude Code's Bash tool inherit when OTEL tracing is enabled, according to the changelog entries for versions 2.1.97 and 2.1.98. Passing it down lets spans from child processes correctly parent to Claude Code's trace tree. The variable is tied to tracing being switched on.